Longer output and lower cost come from the same route on Claude Opus 4.8. The synchronous Messages API stops at 128K output tokens and charges base prices. The other route takes 50% off input and output, and it allows as many as 300K output tokens in beta, on the condition that the request carries the `output-300k-2026-03-24` beta header. That route is the Message Batches API.